"Type or namespace could not be found," says the compiler. A hobbyist is adding Claude to a desktop app that catalogs vinyl records and has copied `using Anthropic.Models.Messages;` into the file. The request types resolve, yet the object that is supposed to send those requests stays underlined in red.

The official Anthropic SDK for C# organizes its types by namespace, and the client is not stored with the message types. `AnthropicClient`, the client class for the Claude API, lives in the root `Anthropic` namespace together with the top-level options. The request and response types, such as `MessageCreateParams`, are in `Anthropic.Models.Messages`. A file that names both the client and non-beta request types imports both:

```csharp
using Anthropic;                 // AnthropicClient, top-level options
using Anthropic.Models.Messages; // MessageCreateParams and other non-beta types
```